Priya shut off user-added plugin marketplaces in the desktop app for her fintech engineering group, then watched a developer use one from the command line anyway. The key that she set, `userPluginMarketplacesEnabled`, belongs to the managed configuration of Claude Desktop on third-party (3P), and it doesn't apply to Claude Code in a terminal.

To cover the terminal, Priya sets marketplace restrictions in Claude Code's own managed settings. The same step matters inside the desktop app. If she deploys Claude Code managed settings to a device, she should restrict marketplaces there too, because in Code sessions those settings can take precedence over the app's restrictions. For a group that works in both Claude Desktop and the terminal, she therefore sets `userPluginMarketplacesEnabled` to `false` in the app's configuration and restricts marketplaces in Claude Code's managed settings.